**Before you click Add: a briefing for organization admins**

A developer asks you to trust another organization because code in a `limited` cloud sandbox of Claude Managed Agents (beta) has to use that organization's credentials. With the admin role in the session's organization (the one that runs the session), you can add its ID on the Security page of the Claude Console, under **Trusted organizations for sandboxes**. The list holds up to 20 and affects only new sessions. It isn't available if your organization has HIPAA readiness on, is on Claude Platform on AWS or Claude Models on Google Cloud (Anthropic managed), or belongs to a K-12 school or district.

**What changes.** The organization's API keys and access tokens start working in your sandboxes. The migration steps for moving Claude API calls out no longer class them as another organization's keys, so those steps leave them where they are.

**What doesn't change.** A Claude Code routine token from that organization is still treated as another organization's key. Calls that trigger its routines must move, as must calls that fail with a key from any organization.

**What you accept.** Malicious code in a sandbox can send your data to any organization on the list, so add only those you trust with everything in your sandboxes. Calls on its credentials follow its data retention, encryption and region settings, and your agent's tool settings, approvals and budget don't apply to them.

**What to schedule.** Ask the developer for a separate cleanup covering both trusted organizations' keys and your own organization's keys. For each group, the remaining calls leave the sandbox and the keys are removed, including any held in a vault.